To keep reasoning consistent, the developer of a drone-mapping agent copied the main thinking configuration into each backup model's entry. The tool-heavy agent now fails with a 400 `invalid_request_error`:

```text
fallbacks.{index}.thinking: `thinking.type` "between_tools" cannot be set on a fallback entry; set it on the top-level `thinking` instead
```

The entries belong to server-side fallback, a beta (header `server-side-fallback-2026-07-01`) on the Claude API and on Claude Models on Google Cloud (Anthropic managed). An entry may carry its own `thinking`, but never with the type `between_tools`. One repair moves the type to the request:

```json
{
  "thinking": { "type": "between_tools" },
  "fallbacks": [{ "model": "<a permitted fallback model>" }]
}
```

The other repair keeps `thinking` on the entry and gives it a different type.